**Choosing the delete command for your platform**

The Claude API's Delete User Profile endpoint (beta) can be reached on three hosts. Every version uses `DELETE`, ends in `/v1/user_profiles/` plus the profile's `uprof_...` ID, and is shown here with `anthropic-version: 2026-10-21`. What differs is the URL and the way the request authenticates. On any of them, stop sending the profile's ID before deleting it.

If you call Anthropic directly with an API key, use `api.anthropic.com` and pass the key as a bearer token:

```bash
curl https://api.anthropic.com/v1/user_profiles/$USER_PROFILE_ID \
    -X DELETE \
    -H 'anthropic-version: 2026-10-21' \
    -H "Authorization: Bearer $ANTHROPIC_API_KEY"
```

If you work on Claude Platform on AWS, the host includes your region. The request is signed with SigV4 from AWS credentials and also carries a session token and a workspace ID:

```bash
curl https://aws-external-anthropic.$AWS_REGION.api.aws/v1/user_profiles/$USER_PROFILE_ID \
    -X DELETE \
    -H 'anthropic-version: 2026-10-21' \
    --aws-sigv4 "aws:amz:$AWS_REGION:aws-external-anthropic" \
    --user "$AWS_ACCESS_KEY_ID:$AWS_SECRET_ACCESS_KEY" \
    -H "x-amz-security-token: $AWS_SESSION_TOKEN" \
    -H "anthropic-workspace-id: $ANTHROPIC_AWS_WORKSPACE_ID"
```

If you use Google Cloud (Anthropic managed), the host is `claude.googleapis.com`, the project appears in the path, and the bearer token is an access token printed by `gcloud`:

```bash
curl https://claude.googleapis.com/v1/projects/$ANTHROPIC_GOOGLE_CLOUD_PROJECT/locations/global/claudeOrganization/invoke/v1/user_profiles/$USER_PROFILE_ID \
    -X DELETE \
    -H 'anthropic-version: 2026-10-21' \
    -H "Authorization: Bearer $(gcloud auth application-default print-access-token)"
```

Of these three commands, only the AWS one sends `anthropic-workspace-id`, and only the AWS one goes without a bearer token.